`suppress_notification: true` belongs on a call that resolves a spend limit increase request when your own system notifies the requester. It applies to approving and to denying in the Spend Limits API, which is available to Claude Enterprise organizations only. An increase request is a member's request for a higher spend limit. The Python SDK spells the value `True`:

```python
client = anthropic.Anthropic()

increase_request = client.beta.organization.spend_limits.increase_requests.deny(
    "slir_01AbCdEfGhIjKlMnOpQrSt", suppress_notification=True
)

print(f"status: {increase_request.status}")
```